Paying $1 less per million input tokens and $5 less per million output tokens is one result of leaving Claude Opus 4.7 ($5 / $25) for its migration target, priced at $4 / $20. The reliable knowledge cutoff also advances from January 2026 to October 2026, while the 1M context window and 128K max output stay unchanged. That target is Claude Opus 5.6. Its adaptive thinking is always on, and its default effort on the Claude API is `medium`, so requests that leave effort unset no longer run at the `high` default of Claude Opus 4.7.